The `span.outcome_evaluation_*` events in Claude Managed Agents (beta) follow the evaluation of an outcome, which is a goal defined for the agent to work toward. `span.outcome_evaluation_start` marks the beginning, `span.outcome_evaluation_ongoing` is a heartbeat sent while evaluation continues, and `span.outcome_evaluation_end` marks a completed evaluation cycle. The result determines what happens next. With `needs_revision`, a further cycle follows. The results `satisfied`, `max_iterations_reached`, `failed` and `interrupted` are all terminal.